**To be thorough when unlinking a customer, I send both the token and the connection ID to Claude's OAuth revoke endpoint. It returns a 400. What am I doing wrong?**

You're sending one identifier too many. The revocation endpoint of Claude Platform OAuth (beta), `https://auth.claude.com/v1/oauth/revoke`, takes your client authentication parameters plus exactly one of `token`, `connection_id`, or `user_profile_id`.

Most refusals there come as HTTP 400 with a JSON body holding `error` and `error_description`. You get `invalid_request` when you send none of the three identifiers or more than one, when an ID is malformed, or when a credential appears in the URL query string. Connection IDs start with `ocon_` and user profile IDs with `uprof_`. Keep credentials in the request body.